Artifacts, in Claude's conversations, are permanent tools and documents created by Claude, designed to be shared or downloaded as more polished work. Anthropic contrasted them with the in-line charts, diagrams and visualizations it announced on March 12, 2026. The in-line visuals serve a different purpose: Claude builds them to aid users' understanding while it is discussing the topic at hand.